A graduate student generates a thesis chapter and finds section titles crammed against the text, one stranded at the bottom of a page, and a custom-styled title missing from the contents list. Anthropic's docx skill explains that in docx-js, the `docx` npm library, the built-in heading styles set no font, spacing or `keepNext`. Every level used (`title`, `heading1`, `heading2`…) should be styled in `styles.default`:

```js
heading1: { run: { font: "Arial", size: 32, bold: true }, paragraph: { spacing: { before: 240, after: 120 }, keepNext: true } }
```

Each level needs its own font even when a document default exists, `before` and `after` even if 0, and `keepNext`. For the table of contents, headings must use the built-in `HeadingLevel.*`; custom heading styles need `outlineLevel` set or they won't appear.